**Q: Why does my quote-build output say "default threshold, not plant-set"?**

That text appears when the Plant context, where the Claude for Manufacturing plugin looks for your plant's own values, holds no machining data. In that case the quote-build skill has no plant setup values, no tool-change values and no cell map to work with. It also lacks a variance threshold chosen by your plant, so it uses 15% and prints it as "default threshold, not plant-set". The wording tells the estimator that the 15% figure is the skill's default and did not come from the plant.